Orchestration mode operates at the level of a whole session rather than a single request. In Anthropic's Python example for the Claude API, which runs `claude-opus-5-6`, switching the mode on tells the model to put maximum thoroughness behind each substantive request that follows. The model is meant to scout the task itself first and then, by default, fan the work out to subagents running in parallel. The setting stays in force until the mode is turned off, at which point the orchestration tool returns to per-request opt-in.